**When bug reports outpace triage**

A team that receives bug reports in Slack faster than it sorts them can arrange for each one to be answered. Reproducible bugs get a draft pull request with the area owner tagged, and the rest get a reply listing the attempts made. The coverage comes from stating both branches in one message to Claude Tag, posted in a channel with a code connection like GitHub:

```text
@Claude when a bug report lands in this channel, try to reproduce it. If you can, open a draft PR and tag the area owner; if you can't, reply with what you tried.
```

This standing form of prompt sets up a watch on the bug channel.